After a job is cut short, will the "in progress" row on a construction firm's drawing-review dashboard ever close? The developer is about to add a timer that force-closes stale stages.

Usually no timer is needed. The job is a workflow run from dynamic workflows in Claude Managed Agents (beta, `managed-agents-2026-04-01`), and its stages are phases. The platform guarantees that every phase that starts also ends. A phase still open when the run ends receives its `workflow_run.phase_ended` ahead of the run's `workflow_run.status_ended`, so by the time the run's end is handled, its rows are already closed.

Archiving is the exception to watch. Once the session is archived, neither of those events arrives on the stream, and a dashboard that only listens would leave the row open. In that case the client lists the session's events and reads both from there.